**Q: My understanding is that any security vulnerability in an MCP SDK is automatically `P0`. Correct?**

Not every one. Under the Model Context Protocol (MCP) SDK tier labeling rules, an issue is `P0`, the critical priority, when it is either of two things:

- A security vulnerability with a CVSS score of 7.0 or higher, which is High or Critical severity.
- A core functionality failure that prevents basic MCP operations.

A vulnerability that scores below 7.0 therefore doesn't meet the security condition. The threshold is inclusive, so a score of exactly 7.0 qualifies. The second condition stands on its own: an issue with no security aspect is still `P0` if it prevents connection establishment, message exchange, or use of the core primitives, which are tools, resources and prompts.